# Memo to a finance colleague: what appears on the bill when our app gives Claude tools

You asked whether the Claude API has a separate "function calling fee". The answer depends on who runs the tool.

Tool use lets Claude call functions. A *client-side* tool runs in our own application, and a request that uses one is priced the same way as any other Claude API request, with nothing extra for the call itself. A *server-side* tool runs on Anthropic's infrastructure and can bring further charges tied to its usage. Web search, for instance, is billed for each search it performs.

Three items therefore make up the price of a request with tools:

1. All input tokens sent to the model.
2. The output tokens the model generates.
3. Usage-based pricing, which applies only to server-side tools.

Item 1 is larger than the visible conversation suggests. Our engineers describe each tool in a request parameter called `tools`, and the names, descriptions and schemas written there are counted as input tokens. A longer tool description is a cost, just as a longer user message is.

For reconciliation, engineering can record the `usage` metrics that come back with each response. They give the input and output token counts, exactly as they do for requests without tools. In the Python SDK, a web search request on Claude Opus 5.6 can be logged like this:

```python
client = anthropic.Anthropic()
response = client.messages.create(
    model="claude-opus-5-6",
    max_tokens=4096,
    tools=[{"type": "web_search_20260209", "name": "web_search"}],
    messages=[{"role": "user", "content": "What is the latest on the Mars rover?"}],
)
print(response.usage)
```

Token counts alone will not explain the whole amount for such a request. Web search and code execution each have their own rates, charged on top of tokens.